**I handle approvals under `isAgentToolUse()` in my Java Managed Agents loop. That covers MCP tools as well, right?**

No. MCP tool calls arrive as their own event kind in Claude Managed Agents, so the loop needs a second branch. Check for the `ASK` evaluated permission on both; the Anthropic Java SDK answers them with the same confirmation event.

```java
var ask = Optional.of(BetaManagedAgentsAgentEvaluatedPermission.ASK);
BiConsumer<String, Boolean> confirm = (toolUseId, allow) ->
    client.beta().sessions().events().send(session.id(), EventSendParams.builder()
        .addEvent(BetaManagedAgentsUserToolConfirmationEventParams.builder()
            .toolUseId(toolUseId)
            .result(allow
                ? BetaManagedAgentsUserToolConfirmationEventParams.Result.ALLOW
                : BetaManagedAgentsUserToolConfirmationEventParams.Result.DENY)
            .build())
        .build());

// inside the event loop
if (event.isAgentToolUse()) {
    var call = event.asAgentToolUse();
    System.out.println(call.name());
    if (call.evaluatedPermission().equals(ask)) confirm.accept(call.id(), approve(event));
} else if (event.isAgentMcpToolUse()) {
    var call = event.asAgentMcpToolUse();
    if (call.evaluatedPermission().equals(ask)) confirm.accept(call.id(), approve(event));
}
```

You write `approve` yourself, and it returns the allow-or-deny decision. Agent tool-use events also expose the tool's `name()`, as printed above.